`unit-economics`, a slash command in the private-equity plugin of Anthropic's `anthropics/financial-services` repository, tells Claude to load a skill of the same name and then analyze four things: customer economics, ARR (annual recurring revenue) cohorts, net retention and revenue quality. The instruction in the command file reads:

```markdown
Load the `unit-economics` skill and analyze customer economics, ARR cohorts, net retention, and revenue quality.
```

According to the repository's README, its agents draft analyst work product for review by a qualified professional, and nothing in the repository constitutes investment, legal, tax or accounting advice.